**SSO and domain verification during the Claude Enterprise seat migration**

Single sign-on (SSO) configuration and domain verification are org-level settings in Claude Enterprise. The seat type migration, which converts Standard and Premium seats to the single Claude Enterprise seat, leaves both completely unaffected. The organization itself also stays the same, with an unchanged ID and UUID. SCIM provisioning is a different matter: organizations that use SCIM with group mappings enabled should confirm after the migration that group assignments reference the new seat type.